**Our org has IP allowlisting enabled for Claude and we proxy through Zscaler. For the Claude in Chrome bridge, can't I just add Zscaler's egress range to the allowlist?**

Not if the range is shared. A shared proxy egress range also admits the proxy vendor's other customers.

The first choice is routing. Send `bridge.claudeusercontent.com`, the WebSocket bridge between Claude Code and the Claude in Chrome extension, through the same proxy egress as `claude.ai` and `api.anthropic.com`. On Zscaler, that can mean placing it in the same app segment, and on Netskope, the same steering policy.

If you can't route it that way, add the egress address your proxy uses for that host to your organization's IP allowlist, but only when that address is dedicated to your organization.